The RBAC Groups API is a beta organization part of the Claude API that works with RBAC Groups, and creating a group with `POST /v1/organizations/rbac_groups` is one of its operations. Its availability is restricted to Claude Enterprise organizations. The restriction applies to the RBAC Groups API as a whole, which means the create endpoint carries it too.